# Planning memo: regional market report as an outcome-driven session

**Goal.** Move a report generator from the Messages API web tools to an outcome-driven, multiagent session in Claude Managed Agents (beta, header `managed-agents-2026-04-01`). One subagent per region is listed in the `predefined_agents` list of `subagents`.

**Source lists.** The `allowed_domains` and `blocked_domains` fields keep their Messages API names, but our data needs three edits:

- The 80-site allow list exceeds the Managed Agents cap of 64 domains per list and must be trimmed.
- Entries like `example.com/news` cannot stay on `web_fetch`, where domains take no path.
- Two regional sites are written with Unicode characters. The Messages API accepted them while recommending against the practice. Managed Agents requires ASCII, so both move to their `xn--` form.

**Dropped options.** Our Messages API tool definitions set `max_uses`, `citations` and `cache_control`. The agent toolset offers none of the three.

**Localization and page size.** Each regional subagent sets `user_location`, which localizes `web_search` results. Only the session's agent (the agent that the session runs) sets `max_content_tokens`, which caps how much fetched content `web_fetch` puts in context. This works because the two settings resolve by fallback and are not combined: the thread's own tool configuration comes first, the calling agent second, and the current configuration of the session's agent last. Every region gets its own locale and inherits the shared cap.

**Grading.** The grader in an outcome-driven session has no `web_search` and no `web_fetch`, whatever the domain lists or other web settings say. The plan cannot rely on the grader to open a cited page, and adding hosts to an allow list would not change that.